A classifier refusal is an outcome that an application calling Claude Fable 5.2 (`claude-fable-5-2`) can handle in its own code. Fallback is the step that can follow: the application retries the request on another Claude model. Claude Platform documents the two together as "Refusals and fallback", which explains handling classifier refusals and retrying on a different Claude model.